**What's the difference between "Find" and "Measure" in `/claude-api preserved-thinking-migration`? They sound like one step.**

Find locates edits in your code, and Measure shows their effect on conversations. Both steps of this `claude-api` skill subcommand use a few multi-turn sessions captured from your own integration.

Under preserved thinking, a `thinking` block stays valid only while its prefix (the `system` prompt, `tools`, and messages before it) is unchanged. Find diffs each request against the next and lists every place where your code edits that prefix.

Measure replays the same sessions with `"drop_block"` and reports which conversations lose `thinking` blocks, the turn where it happens, and the reason. The replays are billed Messages API requests, sent only after the skill states the cost and you approve.